**The test bed of "Latency Optimization on the Claude API"**

"Latency Optimization on the Claude API", a Claude Cookbook notebook published November 2, 2026, measures each latency lever on a desk agent for Acme Insurance, a fictional insurer. The set holds 154 tasks, and every task offers the same eight simulated tools: five look things up and three record an answer. Measurements come from live demo cells that can be rerun and from a recorded sweep of 33 configurations of Claude Opus 5.5, Claude Sonnet 5.5 and Claude Haiku 5.5.